Priya, a student on a free ElevenLabs account, wants her Python study buddy to read Claude's answers aloud one sentence at a time. She is unsure which call, speech model and audio format to pick.

The Claude Cookbook's ElevenLabs voice assistant notebook uses the streaming text-to-speech call once for each complete sentence of Claude's reply. It chooses the `eleven_turbo_v2_5` model and the `mp3_44100_128` output format, which it labels the free tier format.

```python
audio_gen = elevenlabs_client.text_to_speech.stream(
    voice_id=VOICE_ID,
    output_format="mp3_44100_128",  # Free tier format
    text=complete_sentence,
    model_id="eleven_turbo_v2_5",
)
```

`elevenlabs_client` is an `elevenlabs.ElevenLabs` client, and `VOICE_ID` is the `voice_id` of a voice returned by `elevenlabs_client.voices.search().voices`. The variable `complete_sentence` holds one sentence cut from Claude's streamed text. Looping over `audio_gen` yields audio chunks as they arrive.